**Q: Datadog is only for watching servers and infrastructure, right?**

No, infrastructure is one of four things it covers. The Claude Marketplace listing for Datadog Agent Observability describes Datadog as "an autonomous observability and security platform." According to that description, engineering and security teams use it to monitor applications, infrastructure, agents and models, all in one place. So the scope that Datadog claims includes AI agents and the models behind them along with conventional applications, and its stated users include security teams as well as engineers.